"Major action + urgency = stop" is a gate in the written-consent skill of Anthropic's corporate-legal plugin (anthropics/claude-for-legal). It triggers only when two conditions are both true. First, the action is a major one-off: M&A, financing, dissolution, a capital structure change, a change-of-control provision, a director election tied to a financing or M&A, a material real estate transaction, or anything that will appear in a future financing or M&A data room. Second, the request contains an irreversibility signal, meaning phrasing that commits the consent to signature on the same turn, such as "send for DocuSign", "sign today" or "need this before market open".